`result.is_error` tells a Python client for the Model Context Protocol (MCP) that a tool call failed inside the tool. A client should check it after each call, because a failing MCP tool returns a result rather than raising an exception. The Python MCP tutorial client passes the flag on to Claude in the tool result, where `tool_result_content` is the tutorial's own helper for the result's content:

```python
tool_results.append(
    {
        "type": "tool_result",
        "tool_use_id": tool_use.id,
        "content": tool_result_content(result),
        "is_error": bool(result.is_error),
    }
)
```